BillingMart's MCP server, a plugin in the Claude marketplace, includes these invoice and estimate tools in its tool list:

```
create_draft_invoice
create_deposit_invoice
convert_estimate_to_invoice
add_line_item
add_to_invoice
```

They sit alongside the server's stated feature of creating draft invoices and estimates in a user's BillingMart workspace, where writes create drafts.